**Where the hash for a guarded edit comes from**

Making an edit conditional on unchanged content, in a Claude Managed Agents memory store (beta), calls for the hash of the text you started from. The memory object already carries that hash, available in the Python SDK as `mem.content_sha256`. Wrap it in a small dictionary:

```python
{"type": "content_sha256", "content_sha256": mem.content_sha256}
```

The name `content_sha256` appears once as the value of `type` and once as a key. Pass this dictionary as the `precondition` argument of `client.beta.memory_stores.memories.update()`, next to `memory_id`, `memory_store_id` and `content`. After a mismatch, re-read the memory and retry.